A small museum runs a cataloguing agent on one machine with Docker Compose. Curators want to upload photographs of objects, and the part-time developer would rather not open a cloud storage account.

No bucket is needed. On a Compose stack for self-hosted Claude Managed Agents, the Files API (in preview) can use a directory as its file store. First check that the host has 1 GiB of memory to spare. Then add this to `compose.config.yaml`:

```yaml
files:
  store: {backend: directory, directory: {path: /srv/files}}
```

Files then live in the stack's `files` volume. The setting takes effect after the server and the sandbox service are restarted with clients stopped and no session running.

One command deserves care from then on. Running `docker compose down -v` deletes the `files` volume and every file in it, so using it to reset the stack would erase the uploaded photographs.